Ten minutes before a phone call with a former supplier, Tobias, who manages a bicycle shop, cannot recall when they last spoke or what it was about.

The catch-up skill in the Bondery plugin for Claude is meant for this moment. Bondery is a personal relationship manager, and according to its marketplace listing, catch-up briefs the user on one person before a meeting, a call or a catch-up. To build the briefing it reads six kinds of information: the person's identity, recent interactions, important dates, relationships, groups and tags. The recent interactions address Tobias's question about their last conversation. The skill handles one person, which fits a single call, and it is marked read only, so getting briefed leaves the supplier's record as it was.